A product director wants her team to use one connected tool without repeated prompts, yet confirm each action in another. Her administrator needs to know how to express that in Claude Enterprise.

The Connectors tab of a custom role, under Organization settings > Roles, handles it. An All connectors row sits at the top, followed by every connector the organization has added. Each row has a dropdown with four options: "Always allow," "Needs approval," "Blocked" and "Custom."

The first two both make every tool on the connector available. Under "Always allow," members can set their own approval to "Always allow." Under "Needs approval," members confirm each call.

The administrator sets All connectors to "Needs approval" as the role's baseline, which also covers connectors added later, and overrides the one trusted connector to "Always allow." These grants stay within the organization-wide tool policy.